# User approval of app tools in MCP Apps

An MCP App can register app tools in a view, a rendered instance of its UI in Claude, so that Claude can alter what the user sees. Where app tools are available (not every organization or conversation has them), Claude asks for the user's approval before such a tool runs. The exception is a call already covered by a saved choice, such as **Always allow**.

The prompt is built from the developer's definition. It identifies the connector and displays the tool's `title`; a tool without a `title` is shown by its `name`. The user can also read the values Claude is about to send, the `description`, and the inputs.

Declining stops the call: the tool never runs, and Claude receives an error result saying so. The prompt can offer **Always allow**, which lets Claude run that tool later without asking. This option disappears for a tool whose input schema is larger than 64 KiB as JSON or nested deeper than 32 levels. Such a tool also reaches Claude with an empty object schema in place of the real one.

A saved choice is tied to the definition that the user approved. Changing the tool's name, title, description, or input schema can bring the prompt back, and so can changing the server tool that opens the view. An editor app that writes the open file's name into a description changes that definition whenever another file opens. Definitions should stay constant, and values that change belong in the tool's results.

One kind of call falls outside this flow. When the view itself calls tools on its own server with `app.callServerTool`, the user sees no approval prompt.